**No content came back while tests were running: what changes in the history?**

Nothing changes at that point. A Messages API response with no content blocks is left out of the conversation by Anthropic's Python loop for Claude async tools, so the earlier tool results remain the last message. An empty response is not treated as a failure, and the loop continues. When the test run finishes, `add_results` swaps that last results message for an updated one and doesn't append another. This works because `last_results`, the record of results with no stored reply, was never cleared. The skip comes from the `if content:` test in `add_response`, which guards both the append and `last_results.clear()`.